A paralegal using a drafting agent is asked how the output should be formatted, with "Summary" and "Detailed" as the choices. She wants neither. Camille, who develops the app, adds a text box under the choices and then wonders where the typed words should go.

In the Claude Agent SDK, Claude's clarifying questions come from the `AskUserQuestion` tool, and the application replies with an `answers` object. Each key is the `question` text, and the value is normally the selected option's `label`. If the application supports free-text input, it uses the user's custom text as the value:

```json
"answers": {
  "How should I format the output?": "A numbered list of action items"
}
```

The key stays the same as for a clicked option. Camille's `canUseTool` callback (`can_use_tool` in Python) returns this object with the original `questions` array in an allow result.